Teams that adopt Resumable Messages on the Claude Messages API still get a discount when they retry a refusal on another model, but it comes from the resumption token. Their refusals report `null` for `fallback_has_prefill_claim` and `null` for the credit token, so there is nothing to copy from those fields. Any request with `resumption` on is also barred from including `fallback_credit_token`, the parameter used by the separate fallback credit beta.